**`get-key-policy`: reading a CMEK key's policy**

`get-key-policy` is the `aws kms` command that prints a key's policy, which helps when troubleshooting an Anthropic customer-managed encryption key (CMEK) held in AWS KMS. Supply the region, the key's ARN and the policy name `default`:

```bash
aws kms get-key-policy \
  --region <REGION> \
  --key-id <KEY_ARN> \
  --policy-name default
```

On Claude Platform on AWS, set the output beside the policy shown on the CMEK setup page. A difference between the two can reveal a key policy mismatch.